**I just saved a new connector and added a plugin in Claude for Government. I figure I now need to push an update through our device management system so people get them, right?**

There is no push step. Once you save a connector (a link from Claude to another service) or add a plugin (a package of skills and commands) in the Claude for Government web portal, Claude Desktop picks it up when it next checks for changes.

Claude Desktop checks for changes at launch and while it runs, and it asks members to restart when a change needs that. Your device management system isn't involved in delivering a connector or a plugin added this way.